# Four companies using vault environment variables in Claude Managed Agents, compared

Vaults in Claude Managed Agents securely hold environment variables and credentials. An agent accesses secrets such as API keys as environment variables at runtime, which lets it authenticate command-line tools (CLIs) and other services while keeping credentials out of prompts and code. Notion, Browserbase, KERNEL and Milana each use the feature to reach something different.

| Company | What the vault gives access to | What the agent gains or does |
|---|---|---|
| Notion | The Notion CLI, rolled out alongside MCP tools | File-upload capabilities |
| Browserbase | The browse CLI | Built the public catalog of browser skills |
| KERNEL | Databases that track usage and customer conversations | Flags usage surges as they happen |
| Milana | A customer's codebase | Finds and fixes bugs automatically |

Notion emphasizes security. It says the rollout satisfied its security team's strict guidelines because sensitive API tokens are never handed to agents.

Browserbase combines vaults with scheduled deployments, the Managed Agents feature that runs an agent on a schedule. A scheduled deployment periodically validates its catalog of browser skills to keep it accurate.

KERNEL says its agent "pulls 30 days of daily usage in seconds," and that the agent helps the team confirm with customers that the activity behind a surge is intended.

Milana uses vaults to connect its AI product engineer securely to a customer's codebase. Besides the automatic bug fixing, large-scale data analysis runs faster than it did before.